**I keep hardcoding my own account and today's date into Jira searches. Doesn't JQL have built-ins for "me" and "this week"?**

It does. JQL, Jira's query language, includes functions for both, and the jira-api skill in Anthropic's claude-tag-plugins repository lists them in its JQL reference. The user-related ones are `currentUser()`, `membersOf("group")`, `currentLogin()` and `lastLogin()`, where `"group"` is replaced by a group name. The time-related ones are `now()`, `startOfDay()`, `endOfDay()`, `startOfWeek()`, `startOfMonth()` and `startOfYear()`. Combining one of each covers your case:

```
assignee = currentUser() AND updated >= startOfWeek()
```

That query uses `currentUser()` in place of your account and `startOfWeek()` in place of a fixed date.